A user who has not named a behavior to prevent can still get hookify rules, because the conversation-analyzer agent looks through user prompts for frustration signals and reports structured findings. That agent is launched when the command is run with no arguments. If the user does supply text, it counts as specific instructions, though Claude is also directed to review the last 10-15 user messages for context and examples. Both paths make up the information-gathering step of the hookify plugin's `/hookify` command.